**Three operations that need narrowing on TypeScript Claude messages**

Replacing content blocks, appending content blocks, and reading `clear_at` or `output_config` all depend on which kind of message is in hand when using `@anthropic-ai/sdk` v1. System messages take different content from user and assistant messages, and only the beta system type has those two fields. Code that accepts any role therefore branches before acting, for instance by passing system messages through untouched:

```typescript
const copy: Anthropic.MessageParam =
  message.role === "system" ? message : { ...message, content: blocks };
```

The branch is a check on `role`.